**Q: I've built an MCP server that can report new incidents. Where does it tell clients that it supports events?**

Your server says so in the capabilities that it returns from `server/discover`. Under SEP-3415, the MCP Events extension proposal created 2026-10-05, you add the key `io.modelcontextprotocol/events` under `extensions`, with a settings object as its value:

```jsonc
{
  "result": {
    // Other response fields...
    "capabilities": {
      "extensions": {
        "io.modelcontextprotocol/events": {
          "listChanged": true
        }
      }
    }
  }
}
```

Here `listChanged: true` states that the server sends `notifications/events/list_changed`. Clients must not send `events/*` requests to a server that hasn't advertised the extension, so this declaration is what lets them start. It applies to protocol revision `2026-07-28` and later, since earlier revisions have no `server/discover`.